In Anthropic's claude-for-legal repository, the ip-legal plugin's `cold-start-interview` skill caps each interview turn at 2-3 questions, and it defines a question as an answerable prompt. Subparts count individually, so a single question with 5 subparts is treated as 5 questions. The skill gives Claude a practical test for batch size: can the user answer without scrolling? A batch that doesn't fit on one screen is too large. Where possible, the skill prefers structured tap-through questions, because they require neither scrolling nor typing.